**Q: I maintain an SDK and I hate conditional logic. Wouldn't it be cleaner to Base64 every `Mcp-Param-{Name}` value, always?**

Cleaner for the code, yes. SEP-2243, the Model Context Protocol proposal for Streamable HTTP headers (created 2026-02-04, status Final), acknowledged that always encoding has the simplest rules, with no conditions or ambiguity. It rejected the option anyway.

`Mcp-Param-{Name}` headers mirror tool parameter values so that load balancers, proxies and similar intermediaries can read them easily. Unconditional encoding would make even a plain ASCII region name unreadable and force intermediaries to decode Base64 before inspecting any value, undermining the proposal's core motivation. Under the accepted design, only unsafe values (non-ASCII characters, leading or trailing whitespace, control characters) are encoded, written as `=?base64?{value}?=`.